Broadcast production and customer service were named as areas that AI would soon enhance at a Korean home shopping company, building on what had begun in quality assurance (QA). The same speaker said the company was turning AI from a support tool into the primary engine of its quality systems. Both remarks, one a forecast and one a description of a change under way, came from Oh Ju-young of Lotte Homeshopping in Anthropic's case study on the company's use of Claude and Sendbird.